The Claude API's rule on blocks from an account that isn't in good standing lets the API drop a thinking block, which is reasoning returned on an earlier turn, when another account produced it and that account is no longer in good standing. It applies to requests to these models:

- Claude Fable and Claude Mythos models
- Claude Opus 5.6
- Claude Opus 5.5
- Claude Opus 5
- Claude Sonnet 5.6
- Claude Sonnet 5.5
- Claude Haiku 5.5

A drop leaves the request successful, and the answer is produced without the dropped reasoning.